Every time the marketing manager at a language-learning startup wants help with a numbers question, she copies the request out of her email, exports results from the warehouse, and pastes both into Claude Cowork by hand. She would like to stop being the courier, but she also wants to decide what Cowork can reach.

Connectors solve this. A connector lets Cowork work directly with one of her systems, and she controls permissions and access. She sets them up in Cowork under Customize → Connectors.

For data questions, three are relevant. Databricks lets Cowork read the semantic layer and run SQL against the lakehouse. Microsoft 365 lets it pull a question from Teams or email and write the answer back as a reply. Snowflake, which is optional, lets it query the warehouse directly when the semantic model doesn't yet hold the answer.